The `content` and `structuredContent` fields are the two places where a tool result carries its output in the Model Context Protocol (MCP) specification, version 2026-07-28. `content` holds unstructured content and can contain multiple items whose types differ from one another. `structuredContent` holds structured content as a JSON value. A result can fill both fields, as this one from a `create_basket` tool does:

```json
{
  "content": [{ "type": "text", "text": "Created basket bsk_a1b2c3" }],
  "structuredContent": { "basket_id": "bsk_a1b2c3" }
}
```